`<kind>` is the middle field of an attack-path line in the patch review brief of the Claude Security plugin for Claude Code:

```
1 | <kind> | <the request and the code it reaches>
```

It holds one word out of three. `opened` marks a path that the change under review opens. `still_reachable` marks the exploit of the finding being patched when another route still leads to it. `set_aside` marks a path that is pre-existing and unrelated to the finding.